A dental hygienist keeps her savings in a Public investment account and already uses Claude most evenings to plan her week. She wonders whether she can look at those investments in the same conversation. Public Holdings is built for that purpose. It is a connector, meaning an add-on that links Claude to an outside service, and it appears in the plugins section of the Claude marketplace. Its job is to bring a user's Public investment portfolio directly into Claude. The tagline on its page sums up the scope: "View your Public portfolio, market data and preflight trades." To set it up, she opens the Public Holdings page at claude.com/marketplace/plugins/public-holdings and selects "Add to Claude," which opens in a new tab.